Every month, staff at a regional museum retype catalog entries from one desktop application into another, because neither program offers an export. A contractor wrote a macro with fixed click positions, and it fails whenever a window moves. The museum's developer wants a model that can work from what is on the screen.

Computer use is the Claude Platform capability for operating a computer this way, and Claude Sonnet 5 supports it. Two identifiers apply to this model: the `computer_toolset_20260801` toolset and the `computer_20251124` tool version. Either is a supported route to computer use on Claude Sonnet 5. For the screen images, the maximum resolution is 2576px / 3.75MP, and Anthropic's internal testing shows 1080p balancing performance and cost well. If the catalog later moves to a web application, Claude Sonnet 5 also supports the browser use tool, `browser_toolset_20260801`, for tasks inside webpages.